**Sending a client tool's output back through the Claude Messages API**

After an application has run its own tool and obtained a value such as `259.75 USD`, it can hand that value to the model in a later `user` message; doing so is optional. In the beta Claude Messages API the value travels in a `tool_result` block. The link to the original call is `tool_use_id`, which equals the `id` of the `tool_use` block that supplied the tool's `name` and `input`.

The call in the response:

```json
[{"type": "tool_use", "id": "toolu_01D7FLrfh4GYq7yT1ULFeyMV", "name": "get_stock_price", "input": {"ticker": "^GSPC"}}]
```

The reply content in the `user` message:

```json
[{"type": "tool_result", "tool_use_id": "toolu_01D7FLrfh4GYq7yT1ULFeyMV", "content": "259.75 USD"}]
```